**Decision guide: choosing a posture for a demand letter**

Before its core questions, the demand-intake skill in Anthropic's litigation-legal plugin (claude-for-legal repository) has Claude settle four case-by-case terms with the user. Together they are called the posture for the matter.

**Is there earlier demand correspondence in the matter file?** If so, the skill tells Claude to read it, since it establishes the register. The instruction on all four terms is "Don't assume."

**How firm should the letter sound?** The choices are measured, assertive and aggressive. Three things bear on the answer: the relationship with the recipient, the amount at stake and whether litigation is likely.

**How long does the recipient get?** The skill lists common response windows by kind of demand:

- Payment demand: 14 days
- Cure: 30 days
- Cease-and-desist: 7 days

These figures are what the skill calls common, and the contract or a protocol may set the period instead.

**Does the letter need a marking?** The markings in question are "without prejudice" and "without prejudice save as to costs". According to the skill, settlement communications need one and assertions of claim often don't. Jurisdiction matters, so the direction is to ask if unsure.

**Whose signature goes on it?** The signer may be the user, the client, the GC (general counsel), or instructed solicitor/counsel.

All four answers are written to a `## Posture` section of the intake file and control the draft that follows.